The `verify` tags used by Anthropic's privilege-log-review skill, namely `[web search — verify]` and `[model knowledge — verify]`, mark citations that the skill says carry higher fabrication risk and should be checked first. The skill belongs to the litigation-legal plugin in the claude-for-legal repository, and it labels each cited authority with its source. Claude is told never to strip or collapse those source tags. They are the reviewing attorney's signal about which authorities to re-confirm before service.